**`resource_links` on `SDKTaskNotificationMessage`**

`resource_links` is an optional array of `SDKMcpResourceLink` entries in the TypeScript Agent SDK, available from v0.3.257. On a `completed` `SDKTaskNotificationMessage`, it lists the files that a backgrounded MCP tool call returned by reference. It has the same limits as `tool_use_result.resourceLinks`: 50 links and 64 KiB. Claude Code omits the field when the result had no links, and also on notifications for tasks that aren't MCP tool calls.

```typescript
function listLinks(message: SDKTaskNotificationMessage) {
  for (const link of message.resource_links ?? []) {
    console.log(link.name, link.uri);
  }
}
```